A mechanic's parts-lookup assistant runs on the Claude SDK tool runner (beta), the helper that executes the tools Claude calls and returns their results. Its developer has three wishes: discard a poor reply and ask again, add an extra instruction mid-conversation, and sometimes assemble a stock-check answer by hand.

All three are the cases for taking over message history: retrying a turn, injecting a follow-up message, and building the tool result yourself. You take over by changing the runner's messages from inside the loop body. The method depends on the SDK. Python uses `append_messages()`, TypeScript uses `pushMessages()` or `setMessagesParams()`, and C# uses `PushMessages()` or `SetParams()`.

For any iteration you take over, the runner stops appending that turn's assistant message and tool results, so keeping the conversation valid becomes your job.